**Q: If my scheduled deployment still says active, it must be healthy, right? And can I just unpause the one marked archived? This is self-hosted Claude Managed Agents.**

Neither assumption holds.

An active scheduled deployment can fail on every run. When its runs report an error, the schedule carries on, but each run fails until you fix that error. Check the runs, not only the state.

Unpausing is the fix for the paused state, not the archived one. Your server archives a scheduled deployment when its agent is archived. To get sessions starting again, create another scheduled deployment and base it on an agent that is active.